At a chain of climbing gyms, the coaching app keeps its own lookup table of members, and the .NET developer would like each Claude request to carry an identifier that the platform itself issued for that person. User profiles in the Claude API C# SDK fit this goal, and they are a non-beta feature.

Three methods manage them: `client.UserProfiles.Create(...)` makes a profile, `client.UserProfiles.Retrieve(id)` fetches one by id, and `client.UserProfiles.List()` lists them. The id that comes back is passed as `UserProfileID` on `MessageCreateParams`, taken from `Anthropic.Models.Messages` because the call goes through `client.Messages.*`:

```csharp
var message = await client.Messages.Create(new MessageCreateParams
{
    Model = "claude-opus-5-6",
    MaxTokens = 1024,
    UserProfileID = profileId,
    Messages = [ new UserMessageParam { Content = "Plan my next session." } ],
});
```

Here `profileId` is the returned profile id, which the app stores beside the member's record.